**Configure, and what follows it**

**Configure** on the Claude Console's **Programs** page (platform.claude.com/settings/programs) tells a Claude Platform company that accepting the Enterprise Frontier Safeguards (EFS, beta) terms has given it access. The next task depends on the feature in use:

* **EFS:** add cloud resources, following the setup guide.
* **Enterprise Data Controls only:** no storage bucket of the company's own is needed.

If **Configure** is missing, the setup guide's part on accepting the terms ends with cases to check.